Some websites may have anti-automation measures, so anyone trying Anthropic's Playwright-based browser example for Claude is advised to be careful about which sites to visit. Personal credentials and sensitive information should stay out of it too, as it is a demonstration tool. These cautions hold even though the browser is isolated inside a container. They are stated in the README of the Browser Automation Demo with Claude, the `browser-use-demo` directory of `claude-quickstarts`.